Helm installs the tunnel stack of an MCP tunnel on a Kubernetes cluster, while Docker Compose runs it on a single host. The tunnel stack is the part of an MCP tunnels deployment (research preview on Claude Platform) that runs inside your own network. Your choice of tool does not restrict how credentials are provisioned. Both support the programmatic-access flow, in which the stack fetches the tunnel token and registers a CA certificate automatically, and the manual flow, in which you do those steps yourself.